**Q: I have an idea for letting MCP clients load a server's tools only when they're needed instead of all upfront. Tools are a primitive, so I bring it to the Core Primitives WG?**

That group is the wrong venue. What you're describing is progressive discovery: Model Context Protocol (MCP) clients learning a server's tools and resources as they need them. The Core Primitives Working Group's charter lists progressive discovery as out of scope, and the Progressive Disclosure WG handles it. The mix-up is understandable, because progressive discovery is a roadmap item in Improved Primitives, the same priority area under which the Core Primitives group is named. Core Primitives currently concentrates on tool result shape, stability, and audience.